An `api-key` header, rather than the `Authorization: Bearer` header used at api.anthropic.com, carries the credential in the request below. The resource name begins the hostname, and the path starts with `/anthropic/v1/skills`:

```bash
curl https://$ANTHROPIC_FOUNDRY_RESOURCE.services.ai.azure.com/anthropic/v1/skills/$SKILL_ID/versions/$VERSION \
    -H 'anthropic-version: 2026-10-21' \
    -H "api-key: $ANTHROPIC_FOUNDRY_API_KEY"
```

The command retrieves one version of a skill, and it is the Microsoft Foundry form of the Get Skill Version endpoint.